The Turkish Airlines MCP App brings several travel tasks directly inside Claude, according to its Claude marketplace listing. Users can search for flights and compare them, check a flight's live status, and look up the details of a booking along with its baggage allowance. The listing also says the app lets users browse city guides and discover promotions.